**Q: Our organization isn't on Claude Platform on AWS. Is the Workspace's `compartment_id` the value Anthropic uses to validate our encryption key?**

It is not. For organizations outside Claude Platform on AWS, the required key configuration for a customer-managed encryption key (CMEK) includes a separate value used during key validation. That value is distinct from `compartment_id`, which identifies the Workspace's encryption compartment in the Claude API's Workspace object. The CMEK integration guide describes the required configuration, so follow it when setting up the key.

Claude Platform on AWS is the exception. It has no separate validation value, and the organization's own key is validated against the Workspace's own `compartment_id` when the key is attached.